**Q: Getting `Session not found` when I message my Claude Code cloud session from the CLI. I'm fairly sure it exists. What do I check?**

Check the identifier you passed. With `claude --cloud <session-id>`, the error `Session not found: <id>` means the ID or URL you gave doesn't correspond to any session you have access to. Open the session at claude.ai/code, compare its URL with the value in your command, and correct any mismatch. Then resend:

```bash
claude -p "your message" --cloud <session-id>
```

An archived session produces a different error, `cloud session <id> is archived and cannot accept new messages`, so the wording tells you which situation you're in.